**Q: Our users keep asking whether their company's existing Claude account could cover the AI features in our app. Is that possible, and where do we start?**

It is possible with Linked billing, a Claude Platform feature in beta on the Claude API. A customer who links to your product pays for the Claude usage inside it through their own Claude organization. The first move is yours: no customer can link until you have set up the product as an OAuth app in the Claude Console. You do that setup once for the product, before any linking happens. The underlying Claude Platform OAuth is prerelease software, so its endpoints, parameters, and behavior can change during the beta, and it might not be suitable for production use.